Nadia keeps the books for a veterinary practice that recently signed up to text clients. Before the first round of vaccine reminders, she wants to know how much balance the account has and whether setup is complete.

The practice uses Sent, and the Sent connector for Claude can check account details, balance, onboarding and KYC status. Its tools for this include `account.get`, `balance.get` and `onboarding.status`. Nadia can ask Claude for the balance and the onboarding state in plain words. If she finds something about the connector worth reporting, Claude can pass it on as well: the `feedback.send` tool sends connector feedback to the Sent team.